`agent-identity/signing-key.pem` is the key that a self-hosted Claude Managed Agents server uses to sign the agent identity tokens naming its agents. Create it at the top of the extracted archive:

```bash
mkdir -m 700 agent-identity
openssl genpkey -algorithm RSA -pkeyopt rsa_keygen_bits:2048 -out agent-identity/signing-key.pem
```

Repeating this step and the public key export can overwrite your key and publish another one. Receivers, the MCP servers or gateways that check the tokens, then refuse your servers' tokens.